Always-on thinking at a default effort of `medium`, a million tokens of context and 128K tokens of output: that is the profile of the default model on Claude Platform. It bills $4 per million input tokens, $20 per million output tokens and $0.20 per million cache-read tokens, unchanged from Claude Opus 5.5. An organization can use it with zero data retention only with Anthropic's authorization; otherwise 30-day retention is mandatory. The model is Claude Opus 5.6, the current Opus.